Oskar is packaging an agent into a container image for a data team. He has two sets of standing notes, one at the level of the user and one for a particular project, and he is unsure where each file belongs.

The Claude Agent SDK keeps such notes in `CLAUDE.md` memory files, with a default location for each of two tiers. The user-tier file lives at `~/.claude/CLAUDE.md`. If `CLAUDE_CONFIG_DIR` is set, it lives as `CLAUDE.md` under that directory instead. The project-tier file lives in the session's working directory, which is also where working-directory artifacts are kept.

Oskar places his user-level notes at the first path and his project notes in the working directory. Since both sit on the container's filesystem and are lost on a restart, scale-down, or node move, any changes worth keeping need storage such as a mounted volume.